When a client lists a skill's versions through the Claude API, the response has to carry the versions themselves and a way to continue to further results. List Skill Versions (`GET /v1/skills/{skill_id}/versions`) puts the versions, each a `SkillVersion` object, in an array named `data`. The continuation value, which is a string token or null, sits beside that array under the name `next_page`.